**Shadow mode** in Inference hooks (Claude Enterprise) has the AI security server return verdicts while a deny blocks nothing. It has no files-only form, so using it to try rules for the beta file checks stops the blocking of prompts and tool calls as well. The alternative is to stay in the current **Mode**, answer `allow` to each file frame (the verdict request about a file), and log the verdict the rules would have given. In that setup, failed file frames count toward the circuit breaker, and a trip stops prompt checks too.